**What extra detail does the server attach when it's the one judging a call, and when should I expect a reason?**

With the `auto` permission policy in Claude Managed Agents, where the server evaluates each call, the tool-use event's `evaluation` nests the server's determination inside an object of its own. A paused call looks like this:

```json
{"type": "auto", "evaluated_permission": {"type": "ask", "reason_code": "indeterminate"}}
```

A call the server found safe and ran has no reason attached:

```json
{"type": "auto", "evaluated_permission": {"type": "allow"}}
```

Expect a `reason_code` on `ask` and `deny` outcomes. The nested `type` is always identical to the event's top-level `evaluated_permission` string, so the new information in the nested object is the reason.